# Code review: a file-creating script on the Claude Agent SDK for Python

**Intent of the change:** have Claude create `hello.py` in the project folder, and print only what Claude says.

```python
import anyio
from claude_agent_sdk import query, ClaudeAgentOptions

async def main():
    options = ClaudeAgentOptions(
        allowed_tools=["Read", "Write", "Bash"],
        permission_mode='acceptEdits'
    )
    async for message in query(prompt="Create a hello.py file"):
        print(message)

anyio.run(main)
```

**Comment 1, blocking.** The `options` object is built and never used. The Claude Agent SDK for Python receives settings through a `ClaudeAgentOptions` object passed to the call, in the way that `ClaudeAgentOptions(system_prompt="You are a helpful assistant", max_turns=1)` is followed by `query(prompt="Tell me a joke", options=options)`.

**Comment 2, approved.** The permission values suit the task. Once passed, they auto-approve the Read, Write and Bash tools, and `'acceptEdits'` auto-accepts file edits.

**Comment 3, blocking.** Nothing names the project folder. The working directory is set with `cwd`, which takes a string such as `"/path/to/project"` or a `pathlib.Path`.

**Comment 4, blocking.** `print(message)` writes out whole message objects. For Claude's text alone, test for `AssistantMessage`, walk `message.content`, and print `block.text` for each `TextBlock`. Import both classes from `claude_agent_sdk`.

**Suggested revision:**

```python
import anyio
from pathlib import Path
from claude_agent_sdk import query, ClaudeAgentOptions, AssistantMessage, TextBlock

async def main():
    options = ClaudeAgentOptions(
        allowed_tools=["Read", "Write", "Bash"],
        permission_mode='acceptEdits',
        cwd=Path("/path/to/project")
    )
    async for message in query(prompt="Create a hello.py file", options=options):
        if isinstance(message, AssistantMessage):
            for block in message.content:
                if isinstance(block, TextBlock):
                    print(block.text)

anyio.run(main)
```